**A short glossary of Claude prompt caching terms**

**Prompt caching.** A Claude API feature that lets a request resume from a prompt prefix that an earlier request stored. The Messages API offers two ways to opt in, automatic and explicit, and every active Claude model supports both.

**Automatic caching.** One `cache_control` field at the top level of the request body. It works on all platforms apart from Amazon Bedrock (`bedrock-runtime`).

**Explicit cache breakpoint.** A `cache_control` marker attached to an individual content block, which ends the cached prefix at that block.

**Breakpoint slot.** One of the 4 places available for a breakpoint in a single request. The automatic breakpoint takes a slot of its own, so it can sit beside at most three explicit markers. Sending four block-level markers together with the top-level field produces a 400 error.

**TTL.** The lifetime of a cache entry. A top-level `{"type": "ephemeral"}` selects the 5-minute default, and tokens written under it are billed at 1.25 times the base input price. The longer option lasts 1 hour and bills writes at 2 times base input:

```json
{ "cache_control": { "type": "ephemeral", "ttl": "1h" } }
```

**Lookback window.** The 20 block positions that the system checks for each breakpoint when it searches for an earlier cache entry. Automatic and explicit caching run on one infrastructure, so this window is the same for both, as are pricing, minimum token thresholds and context ordering requirements.

**Prompt length.** The token count that sets the rate on a model priced by prompt size, such as Claude Haiku 5.5, which has one set of prices up to 100,000 tokens and another above that. Cache reads and cache writes are both included in the count.